**Nothing to add, yet the turn continues**

Sending a request with no messages may look pointless, but it is one of two ways to continue a paused turn on a thread in the Claude SDK. The other way is to create a new tool runner on that thread. In neither case do you attach the resumption token, because the SDK supplies it. The component that does so is the thread helper, working with the Resumable Messages beta (`resumption-2026-10-08`).